"They were on it when we started, and now they're gone. Do we cut them over?" The question comes from a developer at a code-documentation tool, whose largest client has disappeared from Anthropic's list of companies that qualify for zero data retention (ZDR).

Coming off the ZDR eligibility list doesn't end eligibility. An end customer who was eligible when the platform first served them with ZDR stays eligible even after removal, unless Anthropic tells the platform otherwise. The moment that counts is that first service with ZDR.

Claude Opus 5.6 has a dated rule. For that model, the end customer must be eligible when the platform first serves them with ZDR on or after February 1, 2027. Before serving this client on Claude Opus 5.6 with ZDR from that date, the developer needs the client to be eligible at that point.